Having seen long AI-written documents thin out near the end, a sector head worries that a 40-page stock report will be trimmed to save output. The initiating-coverage skill in Anthropic's financial-services repository addresses this in its Task 5 (Report Assembly) instructions, under the heading "SPARE NO TOKENS OR EFFORT". Claude is told to use the entire token budget if needed, with the remark "This is what it's for". It is told to write every section in full, with no summaries or placeholders. Every one of the 25-35 charts from Task 4 is to be embedded throughout the document, and every financial table is to be extracted from the Excel model, none skipped. The stated reason is that this report is the final deliverable after four previous tasks.